Hana, a tech lead at a publishing company, has switched off Claude's role in merge sign-off. Looking through open pull requests, she sees six that still carry a green approval from Claude, and she assumed those would stop mattering.

They may still matter. Under Claude Approvals, the GitHub check that reports who still has to approve a pull request, an enforced policy can let Claude approve. GitHub can continue to count those approving reviews when they are left on open pull requests.

The last step of turning off Claude Approvals covers this: on every open pull request that Claude approved, dismiss Claude's review in GitHub. Hana does that for all six. It comes after the three earlier steps, which are checking how GitHub treats stale approvals, no longer requiring the **Claude Approvals** check, and turning Approvals off.